**Q: Quick one: does loading skills from a GitHub repo need any particular tool turned on in Managed Agents?**

It needs `read`. In Claude Managed Agents (beta), discovery of skills in a mounted GitHub repository depends on the `read` tool, which belongs to the agent toolset. That tool is enabled by default, so an agent with default tool settings picks up skills from the repository's root `.claude/skills` directory without extra configuration. If you disable `read`, the agent doesn't load repository skills at all, even when the repository is mounted and the skill folders are laid out correctly. Keep `read` enabled on any agent that should use skills stored in a repository.